# Decision guide: which variable reference to write in Claude Code's `.mcp.json`

The `.mcp.json` file configures Model Context Protocol (MCP) servers for Claude Code, and its values can refer to environment variables. These cases decide how to write a reference and what to expect from it.

**Most people can use the same value.** Write `${VAR:-default}`. Claude Code takes `VAR` when it is set and falls back to `default` when it is unset.

**Each person must supply a value.** Write `${VAR}`, which expands to whatever `VAR` holds. If someone has not set it, `claude mcp list` prints a missing-variable warning for that server. Setting the variable or adding a `:-default` fallback resolves it.

**Someone wants to return to the default.** They should unset the variable. Assigning an empty string leaves it set, so the fallback is skipped: `${API_BASE_URL:-https://api.example.com}/mcp` collapses to `/mcp`, and `claude mcp list` says `'url' is not a valid URL`.

**The variable is a credential in a remote server's `url` or `headers`.** Check its name first, because some credential variables read as empty in those two fields and produce no missing-variable warning. They fall into three groups:

- Claude Code's own credentials, such as `ANTHROPIC_API_KEY` and `ANTHROPIC_AUTH_TOKEN`
- cloud provider credentials, such as `AWS_BEARER_TOKEN_BEDROCK`
- other credentials the environment carries, such as `HTTPS_PROXY` and `NPM_TOKEN`

Names beyond these groups, `API_KEY` among them, expand normally.

**The variable is a provider base URL.** `ANTHROPIC_BASE_URL` and similar variables do expand, so `"url": "${ANTHROPIC_BASE_URL}/mcp"` works. The exception is a URL whose value embeds a credential, such as a username and password.